A developer of a booking web app worries that an automated review will try to lock everything behind a login, including the login page and the public calendar.

The Default Attack Surface Reduction stage of the Claude Security plugin takes developer intent into account. Its authentication axis asks whether an unauthenticated attacker can reach a piece of code. It recognizes that in many cases code is meant to be reachable pre-authentication, that is, before login. The goal is to find the cases where that was not intentional, and to move code post-authentication where that is the developer's intention.

A separate interaction axis asks whether reaching the code requires any victim action. Code that needs none is 0-click, and code that needs an action from the victim is 1-click. The direction of improvement is from 0-click to 1-click.